**Checking a project's visibility and deletion**

Who can see a project, and whether an end user has deleted it, are both answered by List projects (`GET /v1/compliance/apps/projects`) in Anthropic's Compliance API. Access limited to the creator and specified collaborators shows as `is_private: true`, and organization-wide visibility shows as `is_private: false`. An end user's deletion is recorded as a date-time in `deleted_at`, which otherwise stays null. Projects with `is_coordinated` true, whose conversations are remote sessions, are always private and never carry a deletion time.